The Ashby plugin for Claude lists 16 tools on its Claude marketplace page. Four of them are record lookup tools: `describe_object_fields`, `filter_records`, `search_records_by_name` and `get_record_details`. A further tool among the 16 is `search_product_docs`. The plugin connects Claude to recruiting data kept in Ashby.